A junior admin at a ski resort, where Claude reads lift status data, wants a plain pass-or-fail signal before updating the connection. The verification script for MCP tunnel releases in Claude Enterprise gives one, with cosign 3 or later:

```bash
(
  set -- \
    --certificate-identity-regexp '^https://github\.com/anthropics/(mcp-gateway|tunnel)/\.github/workflows/publish\.yml@refs/heads/main$' \
    --certificate-oidc-issuer https://token.actions.githubusercontent.com
  for REF in \
    us-docker.pkg.dev/anthropic-public-registry/charts/tunnel@<chart-digest> \
    us-docker.pkg.dev/anthropic-public-registry/images/tunnel-gateway@<gateway-digest> \
    us-docker.pkg.dev/anthropic-public-registry/images/tunnel-client@<client-digest>
  do
    cosign verify "$@" "$REF" > /dev/null &&
      cosign verify-attestation --type slsaprovenance1 "$@" "$REF" > /dev/null &&
      echo "Verified $REF" || exit 1
  done
)
```

The digests come from the MCP tunnel releases page. Each artifact gets a signature check followed by a provenance check, and its `Verified` line prints only if both succeed. Because of `|| exit 1`, the first failure ends the loop and later artifacts go unchecked. The admin counts the lines: three means deploy by these digests, and anything fewer means the release must not be deployed.